# Commit message: move the inventory request to an MCPToolset

**Subject:** Replace `tool_configuration` with `mcp_toolset` in the MCP connector call

**Why.** Our Messages API request reaches a remote Model Context Protocol server through the MCP connector (beta). Its server entry included this block:

```json
"tool_configuration": {
  "enabled": true,
  "allowed_tools": ["tool1", "tool2"]
}
```

The presence of `tool_configuration` marks a request as the `mcp-client-2025-04-04` format, which is deprecated. The migration path leads to `mcp-client-2025-11-20`. In that version tool settings sit in an MCPToolset, an object in the `tools` array whose type is `mcp_toolset`.

**What changed.** The beta header is now `mcp-client-2025-11-20`, and the body reads:

```json
{
  "model": "claude-opus-5-6",
  "max_tokens": 1000,
  "messages": [{"role": "user", "content": "Which items are low on stock?"}],
  "mcp_servers": [
    {
      "type": "url",
      "url": "https://mcp.example.com/sse",
      "name": "example-mcp",
      "authorization_token": "YOUR_TOKEN"
    }
  ],
  "tools": [
    {
      "type": "mcp_toolset",
      "mcp_server_name": "example-mcp",
      "default_config": {"enabled": false},
      "configs": {
        "tool1": {"enabled": true},
        "tool2": {"enabled": true}
      }
    }
  ]
}
```

**Notes for reviewers.**

- The old `enabled: true` has become `default_config.enabled: false`, and this is intended. An allowlist now starts with tools disabled by default and enables the chosen ones by name.
- `configs` is an object. `allowed_tools` was an array of names, so the helper that appended strings to it now adds a key per tool with the value `{"enabled": true}`.
- The server exposes the same two tools as before, `tool1` and `tool2`.
- The new header is one of two that every supported platform lists. The other is `mcp-client-2026-11-21`.